**Practice problems: closing out an eval-driven Claude cost reduction**

These problems use a measured migration on a frontier-hard eval. A search over model tiers and effort levels selected a cheaper Claude configuration in a selection round, then ran a pre-registered confirm: fresh runs of the identical configuration, with a stability clause.

**Problem 1.** The winner scored 11 of 20 on selection, one point above the quality floor. Is that a reliable pass?

*Answer.* No. The three confirm runs drew 11, 6 and 11 with the configuration unchanged, which shows that one repeat with a one-point margin is weak evidence.

**Problem 2.** The confirm failed its stability clause, although the cost saving held. What verdict goes in the report?

*Answer.* State all three findings: "cost cut firm, mean quality comparable within noise, noisier than baseline". Winning the search does not guarantee passing the confirm.

**Problem 3.** Selection and confirm give different numbers. Which one leads the report?

*Answer.* The confirm's number is the headline, and the selection round's is not.

**Problem 4.** The eval harness's token ledger shows -43% against the old-model baseline. A colleague re-prices both arms the way the Claude API bills cached tokens, with exact token counts from the cache breakpoints, and gets about -40%. Is either comparison invalid?

*Answer.* Neither is. Each figure costs both arms on one basis, so each is like-for-like. A harness ledger can show a reduction a few points larger than API billing does, so state the basis beside the figure.